**Q: I keep reading about "marketplaces" for Claude Code plugins and I pictured an app store with a backend somewhere. What is one, really?**

It's simpler than a store. In Claude Code, a marketplace is a catalog of plugins that a repository defines in a file named `.claude-plugin/marketplace.json`. That JSON file is the catalog itself.

This gives you a way to check what a marketplace offers without starting Claude Code. Go to the marketplace's repository on GitHub and open `.claude-plugin/marketplace.json`. For Anthropic's official marketplace, `claude-plugins-official`, the repository is `anthropics/claude-plugins-official`, and the file there shows the plugins that the marketplace lists.